A tester at a company that runs online cooking lessons reports odd results in the iOS app. After a brief signal drop, a "welcome" action fires twice, and a guest held at the door before admission is treated like the instructor.

The event and state handling check in the Meeting SDK iOS preflight runbook, part of the Zoom plugin for Claude, covers both reports with three instructions. Meeting and session state changes should be correlated with participant identity and role. Reconnect and waiting-room transitions should be handled explicitly. Callback, promise and event handlers should be kept idempotent, meaning that running one again has no additional effect, to avoid duplicate actions.

The developer who takes the ticket can review each handler in turn: whose state changed and in what role, what happens on reconnect or in the waiting room, and whether a repeat call duplicates anything.